**Q: I never set a permission mode in Claude Code, and after updating to 2.1.284 my sessions open in auto mode. I'm guessing that's intended and not specific to my plan?**

Yes, that is intended. Claude Code 2.1.284 changed interactive terminal sessions and VS Code sessions to start in auto mode, one of the tool's permission modes, when no permission mode is configured. The change applied on every plan and provider, so it does not depend on your subscription or on where you access the models. The condition is that nothing is configured: the `permissions.defaultMode` setting still overrides the auto mode start. If you want sessions to begin in a different mode, set `permissions.defaultMode` to that mode.